A Model Context Protocol (MCP) server on specification version 2026-07-28 is allowed to have no prompt templates at a given moment and to add or remove them later. It is not allowed to offer a different set just because a client is on a different connection, or to alter the set because of some other request sent on that connection. These rules govern its reply to `prompts/list`, which a server declaring the `prompts` capability is obliged to answer with the prompts currently available to the client asking.